`@anthropic-ai/sdk` is the npm package for the Anthropic TypeScript SDK, which lets TypeScript programs call the Claude API. The quickstart prepares a project directory with `npm init -y`, sets the package type to `module` with `npm pkg set type=module`, and then installs the SDK. After the code is saved as `quickstart.ts`, the command `npx tsx quickstart.ts` runs it.

```bash
mkdir claude-quickstart && cd claude-quickstart
npm init -y
npm pkg set type=module
npm install @anthropic-ai/sdk

# after writing quickstart.ts
npx tsx quickstart.ts
```